**People keep telling me to "promote" actions out of bash in my Claude API agent. What does that mean, and what do I get?**

Promoting an action means giving it its own dedicated tool, such as `send_email` or `edit`, instead of letting Claude perform it through a shell command. The gain goes to your harness, the code that handles the tool calls Claude emits. It gets a hook specific to that action, with typed arguments in place of bash's opaque command string.

With that hook the harness can do four things: intercept the call, gate it (for example behind user confirmation), render it with custom UI, or audit it. Bash can still perform the action, but every bash call has the same shape, so it offers no such hook.